Generic retry middleware that resends every failed `POST` needs one exception for the beta Claude Tag API, available to Claude Enterprise organizations only. A timeout or a `5xx` status calls for a brief wait and a listing of your Bundles before anything is resent, because a repeat makes a second Bundle and no endpoint accepts an `Idempotency-Key`. The exception is the request that creates a Claude Tag Bundle.